**Q: We do a Voice of Customer synthesis every quarter in Claude Cowork. Do I really have to set up the files and re-explain my instructions each time?**

You don't. When the task recurs, create a project from your working folder, the folder on your machine that Claude reads the feedback files from and writes the brief back to. The project keeps three things attached: your sources, your instructions, and memory. For a quarterly run, that means this context stays with the project and is there when you come back to produce the next brief.